**Turning a PR comment into commits**

Someone writes `@claude implement the spec in the linked Linear issue` on a pull request, and Claude answers with pushed commits plus comments explaining the work. That takes two comment triggers, a condition that checks for the mention, four write permissions plus read access to actions, a checkout, and the Claude Code GitHub Action. Saved as `.github/workflows/claude.yaml`, the workflow reads:

```yaml
name: Claude Code
on:
  issue_comment:
    types: [created]
  pull_request_review_comment:
    types: [created]
jobs:
  claude:
    if: contains(github.event.comment.body, '@claude')
    runs-on: ubuntu-latest
    permissions:
      contents: write
      pull-requests: write
      issues: write
      id-token: write
      actions: read
    steps:
      - uses: actions/checkout@v6
        with:
          fetch-depth: 1
      - uses: anthropics/claude-code-action@v1
        with:
          anthropic_api_key: ${{ secrets.ANTHROPIC_API_KEY }}
          claude_args: "--max-turns 5 --model claude-sonnet-5"
```